Rosa runs a small agency and is writing a Claude Code plugin command that should look up active items in an outside service and show her team a tidy list. She is unsure how to order the instructions.

The MCP (Model Context Protocol) integration guide in the plugin-dev toolkit, `tool-usage.md` in `anthropics/claude-plugins-official`, offers a four-step pattern named "Search and Process":

```markdown
Steps:
1. **Search**: mcp__plugin_api_server__search with filters
2. **Filter**: Apply additional local filtering if needed
3. **Transform**: Process each result
4. **Present**: Format and display to user
```

Here `mcp__plugin_api_server__search` is an example tool name. Rosa's command first calls her server's search tool with filters, narrows the results locally only if that is needed, processes each remaining result, and finally formats them for display.